**Why Claude Code gateway tests target `/v1/messages`**

An administrator checking a gateway during an organization's Claude Code rollout sends requests to `POST /v1/messages`. That path belongs to the Anthropic Messages API, which most gateway products serve and which the rollout steps take as their default. It is one of several formats Claude Code supports. The underlying rule is that an LLM gateway for Claude Code has to accept a supported API format, whether the Anthropic Messages API or another on the supported list.